A company's filings do not always agree with each other. The revenue assumptions in a quarterly 10-Q may be out of step with a risk factor described in the annual 10-K, or a regulatory requirement that was not disclosed may shift a product's timeline. Spotting such conflicts takes reading several documents side by side, which Claude Opus 5.5 does when the files are uploaded to Claude at the same time. Before relying on a flagged conflict, open the cited filings and check it.